**List Skills on Claude Platform on AWS**

On Claude Platform on AWS, List Skills (`GET /v1/skills`) is served at `aws-external-anthropic.$AWS_REGION.api.aws` and is called with a SigV4-signed request. The curl option `--aws-sigv4` signs it, `--user` supplies the AWS access key ID and secret access key, and headers carry the version, the session token and the workspace ID.

```bash
curl https://aws-external-anthropic.$AWS_REGION.api.aws/v1/skills \
    -H 'anthropic-version: 2026-10-21' \
    --aws-sigv4 "aws:amz:$AWS_REGION:aws-external-anthropic" \
    --user "$AWS_ACCESS_KEY_ID:$AWS_SECRET_ACCESS_KEY" \
    -H "x-amz-security-token: $AWS_SESSION_TOKEN" \
    -H "anthropic-workspace-id: $ANTHROPIC_AWS_WORKSPACE_ID"
```